A `span.model_request_end` event in Claude Managed Agents holds more than its `model_usage` token counts. It has its own `id`, a `type`, a `processed_at` timestamp, a boolean `is_error`, and `model_request_start_id`, whose value is an event ID. In the payload below, the event is `sevt_456`, it reports no error, and its `model_request_start_id` is `sevt_123`.

```json
{
  "type": "span.model_request_end",
  "id": "sevt_456",
  "is_error": false,
  "model_request_start_id": "sevt_123",
  "model_usage": {
    "cache_creation_input_tokens": 0,
    "cache_read_input_tokens": 6656,
    "input_tokens": 3571,
    "output_tokens": 727
  },
  "processed_at": "2026-04-07T04:11:32.189Z"
}
```